**`blockedMarketplaces`**

`blockedMarketplaces` is the Claude Code managed setting that blocklists plugin marketplace sources. It accepts the same source objects as the `strictKnownMarketplaces` allowlist, such as `github`, `git`, `url`, and `hostPattern` entries. Claude Code evaluates it before the allowlist, which means a source appearing on both lists ends up blocked. This policy blocks all marketplace repositories belonging to one GitHub owner:

```json
{
  "blockedMarketplaces": [
    { "source": "github", "repo": "untrusted-org/*" }
  ]
}
```